**Test plan: integration tests for a Security posture client**

*Scope.* Our client calls `GET /v1/compliance/organizations/{organization_id}/security_posture` in Anthropic's Compliance API. These tests cover the `compliance_api_accessed` activity, the entry that marks a read, and how the client treats the response timestamp. They use a Compliance Access Key for the parent organization with `read:compliance_org_data`. A key for a single organization on Claude Enterprise follows the same recording rule.

*Rule under test.* One activity is recorded when the request passes three checks (key, scope, and version) and carries no query parameter. Success is not among the conditions.

| Case | Request | Response | Meets the recording conditions? |
| --- | --- | --- | --- |
| A | Well formed, names a linked organization | Success | Yes, one activity |
| B | Well formed, names an organization that does not exist | 404 | Yes, one activity |
| C | `anthropic-version` header left out | 400 | No, version check |
| D | Key lacks both `read:compliance_org_data` and `read:org_audit` | 403 | No, scope check |
| E | Any query parameter added | 400 | No, query parameter |

Case B is the important one: the request failed, and it still counts exactly as case A does.

*Assertions for case A.* Because the key belongs to the parent organization, expect `organization_uuid` on the activity to be `null`. Find the organization that was read in the activity's `url`. A test that matches on `organization_uuid` would never find this entry.

*Timing.* `evaluated_at` in the response is the time of the call, when all controls were evaluated, so do not compare it with a fixed value. Avoid any test that edits a setting and immediately asserts the new value: the timestamp does not promise that changes from the preceding few minutes are included.